To show the route to better margins, an initiation report's thesis uses a waterfall or line chart called the Margin Expansion Pathway. To set the company against its competitors on key dimensions, it uses a 2×2 Competitive Positioning Matrix. For market size over time and the company's opportunity, it uses a stacked area TAM Growth Chart. All three are specified by the Equity Research Initiation Report Template of the initiating-coverage skill, in Anthropic's anthropics/financial-services repository.